Gout and RA are chronic diseases in which treatment escalates, so a reader of a competitive map needs to see the treatment ladder and the place that the drug under study takes on it. A map ordered from first line to second line to third line and then pipeline (1L → 2L → 3L → Pipeline) makes both visible. That arrangement is the "By Line of Therapy" framework in the synthesis phase of asset-comps, a workflow in the `anthropics/life-sciences` repository.